Separating connection details from tool settings is the core edit when moving a Claude Messages API request from `mcp-client-2025-04-04` (deprecated) to `mcp-client-2025-11-20` of the beta MCP connector for remote Model Context Protocol servers. The `mcp_servers` entry keeps four fields: `type: "url"`, `url`, `name` and `authorization_token`. Its `tool_configuration` object is removed. Tool settings go in a new `tools` item that points back to the server by name. For a server whose `name` is `example-mcp`, that item has the type `mcp_toolset`:

```json
{"type": "mcp_toolset", "mcp_server_name": "example-mcp"}
```